**I assumed a Claude Managed Agents session budget can only be raised. Is that right? And if I send "500", is that five hundred dollars?**

Neither assumption holds. A budget amount in Claude Managed Agents (beta) is expressed in cents, so "500" means $5. When you replace the cap with a new `max_list_cost`, the value can be higher or lower than the current cap. The constraint on the number is that it must be strictly greater than the session's consumed list cost. Suppose a session has a cap of "500" and has consumed $2 of list cost. Lowering the cap to "300" is allowed, and so is raising it to "1000". A cap of "200" is not allowed, because it equals the consumed amount instead of exceeding it.